**How much of the `group_by` budget have I spent?**

*I know the Usage and Cost Analytics API caps `group_by` at five dimensions. With project, model and three project tags I figured I'm full. Right?*

You've used two. `claude_project_id` takes one of the five slots and `model` takes another, but project tags take none (project and tag reporting is in beta, header `analytics-usage-cost-2026-08-24`). Tags have a separate cap, which is up to 5 with daily or unset buckets.

Including `model` has other consequences. It counts as another dimension alongside the project grouping, so the request must send `ending_at` (`endingAt` in Java and PHP, `EndingAt` in C# and Go), and its range can't exceed 3 days. A request that misses a limit gets a `400` error.